**How to read the advisor `max_tokens` benchmark**

Anthropic's benchmark for `max_tokens` on the advisor tool definition (`advisor_20260301`, beta on the Claude Messages API) shows advisor output falling roughly 7x at 2048 and roughly 10x at 1024. Use these figures to size the savings ratio, not as a universal baseline. They come from hard reasoning tasks, which elicit substantially longer advisor output than the 1,400 to 1,800 tokens typical of lighter workloads. Accuracy differences across configurations were within noise at n = 40, so validate on your own workload.